A podcast editing service crashes whenever the live feed from its agent reports an error, yet blanket retrying would hide errors that deserve to stop the worker. The Claude Managed Agents Python reference tool loop (`anthropic` 2.19.0+, Python 3.11+) wraps its stream handling in a status check:

```python
while True:
    try:
        async with await sessions.events.stream(session.id) as stream:
            ...  # read history, then live events
    except APIError as error:
        status = getattr(error, "status_code", None) or 500
        if 400 <= status < 500 and status not in (408, 409, 429):
            raise
    await asyncio.sleep(1)
```

`APIError` is imported from `anthropic`, and `sessions` is `AsyncAnthropic(max_retries=10).beta.sessions`. A 4xx status is raised unless it is 408, 409 or 429. Every other `APIError` leads to a one-second sleep and a new connection. An error event delivered inside the stream has status 200, which falls outside the raising range, so the loop reconnects.